**Q: If I've typed half a prompt in Claude Code, can I dictate into the middle of it? Also, what's with the gray text and the bouncing cursor?**

Yes. In hold mode, the push-to-talk form of Claude Code voice dictation, the transcript goes in wherever your cursor is. Move the cursor first, then hold `Space` and speak. Afterward the cursor sits at the end of the inserted words, so holding `Space` again appends more.

The dimmed text is your speech before the transcript has been finalized, which happens when you release the key. The moving bar is the prompt cursor showing your microphone level during recording. That animation does not appear if `prefersReducedMotion` is turned on.